The output of the /signature-request skill in Anthropic's Legal Productivity Plugin is a report headed "Signature Request". It covers document details (type, parties and page count), a pre-signature check marked PASS or ISSUES FOUND, a signing configuration table, CC recipients, a status and next steps. Part of the template reads:

```markdown
## Signature Request: [Document Title]

### Document Details
- **Type**: [MSA / NDA / SOW / Amendment / etc.]
- **Parties**: [Party A] and [Party B]
- **Pages**: [X]

### Pre-Signature Check: [PASS / ISSUES FOUND]
```

The table's columns are Order, Signer, Email and Role.